A graduate student named Wei attached a stack of long journal articles to a Claude chat and asked for a comparison. Claude showed this: "Your message will exceed the length limit for this chat. Try attaching fewer or smaller files or starting a new conversation." Wei waited an hour and tried again, thinking it was a usage cap.

This is Claude's length limit error, and it concerns size. It appears when a message exceeds the maximum input length allowed, and it means the message is too long and needs to be shortened before it is sent.

The wording points to the remedies. Wei can attach fewer articles, attach smaller files, or begin a new conversation. Sending two papers at a time in place of the whole stack is one way of cutting the message down.